Design and Slides are features for making designs and slide decks with Claude. Anthropic's changelog announced that both became generally available in Claude Desktop on third-party (3P), in an entry titled "Design and Slides are now generally available in Claude Desktop on 3P." The entry lists Claude as the product, Design as the feature, Desktop as the surface, and IT and admins as the department.